`_additionalProperties()` exposes the undocumented properties of a Claude API response to code written with the Anthropic Java SDK. The SDK is typed for convenient use of the documented API, but it also supports undocumented or not yet supported parts, and this method is its tool on the response side. On the request side, the counterparts are `putAdditionalHeader`, `putAdditionalQueryParam` and `putAdditionalBodyProperty`.